Late on a release night, a music-lesson booking site can't authenticate to `auth.claude.com`, and its developer is guessing which JWT claim is wrong. Claude Platform OAuth (a Beta Service, subject to change) offers a record instead. `invalid_client` from the pushed authorization request (PAR) or token endpoint means that the client ID is unknown or that the client assertion, the short-lived JWT that the app's identity provider signs, failed a claims check. The app's **Client authentication history** in the Claude Console names the check that failed.

That history has a gap. The revocation endpoint also returns `invalid_client` when it can't authenticate the app, but those requests aren't recorded there. In that case the developer inspects the assertion by hand, confirming for example that `aud` is the app's configured audience and `iss` is the identity provider's issuer.